**Q: Workload Identity Federation in the Anthropic.Aws NuGet-style package for C#: when was it added? Was it part of 1.0?**

It came well before 1.0.0. Version 0.3.0 of Anthropic.Aws, the AWS package of the Anthropic C# SDK, was released on 2026-05-05 and added three authentication features to the client in one change:

- Workload Identity Federation
- interactive OAuth
- auth profiles

For placement in the package's history, 0.3.0 followed 0.2.0 (2026-04-01), which prepared the AWS package, and preceded 0.4.0 (2026-05-11), which added the AWS client for Claude Platform on AWS. Version 1.0.0 was released on 2026-10-21 and concerned something else, namely support for API version 2026-10-21, listed as a breaking change.